**Headers on a marketplace `url` source**

A marketplace's `url` source, the source a Claude Code marketplace was registered from, can carry headers for authenticating plugin archives. Those headers go to archive downloads on the marketplace URL's origin, which means the same scheme, host, and port. A `headersHelper` command set there (Claude Code v2.1.238 or later), which prints the headers as JSON, runs before each fetch of the marketplace's `marketplace.json` and before each archive download on that origin. Claude Code reuses the output of one run for up to 60 seconds.